Moving Terraform state off a shared network folder is this sprint's job for the platform engineer at an online auction house, whose listing-assistant agent runs on Claude Platform. He wants a list of criteria to test candidate storage against.

State for the Anthropic Terraform provider (`anthropics/anthropic`) should live in a remote backend, and that backend should meet six conditions:

1. It is encrypted.
2. It is versioned.
3. Access to it is logged.
4. Access to it is controlled.
5. It supports locking.
6. Only the pipeline that applies the configuration can read it.

The last condition rules out the current folder, which every developer can open. S3 with a KMS key and least-privilege IAM is one example of a suitable setup. The engineer also keeps `.tfstate` files out of version control, since they must never be committed.